**Scenario: a non-Claude executor, a Claude planner and a checkable output**

Consider a pipeline that converts configuration files between formats. An existing non-Claude model must remain the executor, the model that performs each conversion. The team is running an eval-driven cost-reduction search and asks whether a strong Claude model should join it.

Multi-model topologies, or teams of models, are usually not worth adopting, but this pipeline matches two documented exceptions that warrant a task-shape preflight.

First, the executor is constrained to be non-Claude; a requirement that it be cheap would qualify in the same way. The shape that can pay here is narrow: the strong model makes one plan call up front and has zero interaction with the executor during the run. A design in which the executor consults Claude partway through falls outside this exception.

Second, each conversion leaves a visible, checkable artifact, the output file. This matters because verification transfers from one model to another, whereas capability does not.

Matching an exception only opens the question. Adoption in this search is governed by three gates that the team registered before round 1: quality band, cost margin and mechanism. A candidate change is adopted only if all of them pass. For the quality gate, the team named a band around the incumbent configuration's score before running anything, and the candidate's held-out score has to land inside it.

When the team writes up the search, it leads with the number from the final joint confirm (Step 5), which reports against those same gates. Per-round selection scores stay out of the headline, since three selections in a row, each made on the data that chose it, overstate the combined win.